**Q: Next month our company is putting our Claude Console organization beneath a parent organization. Anything I should prepare for in the tool that fetches Safety Cases?**

Plan to replace its key. On Claude Platform, Console Admin API keys that were created before your organization joins a parent organization lose access to the beta Safety Cases API. After the join, requests with those keys return 403.

The fix is for an organization admin to create another Console Admin API key after the join and give it to your tool. Verify it by listing Safety Cases: a 200 response, even with an empty list, confirms access. Then delete the earlier key if nothing else needs it.